Nobody at a fleet-fueling analytics firm can say which of its AWS accounts already handle Claude requests without retention. The firm calls Claude through Amazon Bedrock, serves clients from several accounts, and accepted terms in Anthropic's Verification Portal some time ago.

On Amazon Bedrock, zero data retention (ZDR) applies to a whole AWS account, so the firm sets it up for each account that serves its end customers. AWS might already have turned on ZDR for some of them. The way to find out is to ask the Anthropic account team which accounts have it.

The terms may need no further action. If the version the firm accepted is the version that the Verification Portal shows, it doesn't accept them again. Because coverage is account-wide, an account that turns out to have ZDR should keep eligible end customers' traffic, and all other traffic moves to an account without ZDR.